**I figured listing prompts in MCP takes no params at all. What does the request look like in 2026-07-28?**

It does take `params`, and the field is required. In Model Context Protocol (MCP) version 2026-07-28, a client asks for the server's prompts and prompt templates with a `prompts/list` request such as this one:

```json
{
  "jsonrpc": "2.0",
  "id": "list-prompts-example",
  "method": "prompts/list",
  "params": {
    "_meta": {
      "io.modelcontextprotocol/protocolVersion": "2026-07-28",
      "io.modelcontextprotocol/clientInfo": {
        "name": "ExampleClient",
        "version": "1.0.0"
      },
      "io.modelcontextprotocol/clientCapabilities": {}
    }
  }
}
```

Here `params` contains only `_meta`. That object carries three keys prefixed with `io.modelcontextprotocol/`: `protocolVersion` set to `"2026-07-28"`, `clientInfo` naming `ExampleClient` version `1.0.0`, and `clientCapabilities` as an empty object.